**Q: So I ran the notebook that makes up test inputs for a prompt, and it printed this "Planning" section along with the data. What's supposed to be in there?**

It's the `<planning>` block Claude writes about how to fill in your template. In the Claude Cookbook recipe "Generate synthetic test data for your prompt template," which sets its model to `claude-sonnet-5-5`, the block has two parts.

First comes a summary of the prompt template and what its creator wants. In the recipe's example, that's a support chatbot for Acme Corporation giving accurate, policy-grounded answers that don't invent information.

Second is an entry for each variable, meaning each `{{placeholder}}` in the template. The entry says who would supply that value in production and what a realistic value looks like. A company or developer supplies `DOCUMENTS`, for example, while a human customer types `QUESTION` into a chat widget or support form.